**Q: First time using the Anthropic Terraform provider. What kind of key goes in `api_key`, and can I keep it out of the file?**

A: The `api_key` argument, which is marked sensitive, takes either an API key or an Admin API key. To keep it out of the configuration, set the `ANTHROPIC_API_KEY` environment variable instead. When `platform` is `aws` (Claude Platform on AWS), the variable is `ANTHROPIC_AWS_API_KEY`. The argument isn't available when `platform` is `google_cloud` or `bedrock`. It also conflicts with `auth_token` and `profile`, so don't set either of those in the same provider block as `api_key`.